**Limits of the report "How people check Claude's work"**

The Anthropic Education Report "How people check Claude's work," dated 2026-09-10, drew on 129 interviews with Claude Academy registrants, 94 of them complete. Participants were self-selected and skewed experienced and technical, so the challenges of newer users were underrepresented. All data was self-reported, and dramatic failures were likely over-represented in what people recalled. The report described its accounts as a catalog of practice in this population rather than a universal benchmark, and it made no prevalence claims about AI users broadly.